# Design Note: Five Ways to Consume a Tool Run in Go

The Anthropic Go SDK has two beta tool runners, objects that manage a conversation in which Claude calls your tools. Both are built from a `[]anthropic.BetaTool` and an `anthropic.BetaToolRunnerParams`:

```go
params := anthropic.BetaToolRunnerParams{
	BetaMessageNewParams: anthropic.BetaMessageNewParams{
		Model:     anthropic.ModelClaudeSonnet5_6,
		MaxTokens: 1024,
		Messages: []anthropic.BetaMessageParam{
			anthropic.NewBetaUserMessage(anthropic.NewBetaTextBlock("What's the weather in Tokyo?")),
		},
	},
}

runner := client.Beta.Messages.NewToolRunner(tools, params)
```

Swapping `NewToolRunner` for `NewToolRunnerStreaming` yields a `BetaToolRunnerStreaming` in place of a `BetaToolRunner`.

**Whole messages with `BetaToolRunner`**

1. `message, err := runner.RunToCompletion(context.Background())` runs the entire conversation to completion. It suits a job that wants one call and one result.
2. `for message, err := range runner.All(ctx)` visits each message in the conversation. Inside, `block.AsAny().(type)` on each entry of `message.Content` separates `anthropic.BetaTextBlock` (read `b.Text`) from `anthropic.BetaToolUseBlock` (read `b.Name` and `b.Input`). A transcript printer fits this method.
3. `message, err := runner.NextMessage(ctx)` moves forward one turn at a time and offers more control. A `nil` message marks the end, and the caller's loop should break on it.

**Events with `BetaToolRunnerStreaming`**

4. `AllStreaming(ctx)` is consumed with two nested loops: `for eventsIterator := range runner.AllStreaming(ctx)` and, within it, `for event, err := range eventsIterator`. Text comes from matching `event.AsAny()` to `anthropic.BetaRawContentBlockDeltaEvent`, then `e.Delta.AsAny()` to `anthropic.BetaTextDelta`, and reading `delta.Text`.
5. `NextStreaming(ctx)` is the step-by-step form:

```go
for !runner.IsCompleted() {
	for event, err := range runner.NextStreaming(ctx) {
		// Handle streaming events...
	}
}
```

The two stepwise methods detect the end differently. A `NextMessage` loop checks for `nil`, whereas a `NextStreaming` loop asks `IsCompleted()`.